**Dividing a history into "summarize" and "keep"**

Take a history of ten messages in which the final four should stay verbatim. The Claude API has no setting that accepts "four", or any other count, so the application divides the list itself: the first six messages are submitted for compaction, and the remaining four are set aside. That dividing position is the cut point of keep-tail compaction, the beta pattern enabled by the `compact-2026-09-04` header. The message located at the cut belongs to the kept side, together with everything after it.